"It basically tied the old one," reports the developer of a gardening-advice chatbot built on the Claude API. A cheaper Claude configuration ran through the eval once and landed a hair under the average of the current setup, and the developer wants to call the two equal and switch.

That single run is not admissible evidence of parity in an eval-driven cost search. A one-repeat score at or just under the baseline mean is as likely to be below baseline as at it. One measured migration handled this by registering its quality floor, the score a candidate must clear, above the baseline mean. The chatbot team can do likewise: before round 1, it fixes a floor such as the baseline's best repeat and states why. Candidates are then judged against that registered number, and a near-tie with the average counts for nothing.